By default, a Claude Managed Agents (beta) session that mounts a GitHub repository gives the agent the skills found on that repository's default branch. Some teams want a fixed version, for instance the skills from one particular commit, or the skills on a different branch. Discovered skills follow whatever state of the repository is checked out, and you choose that state with the `checkout` field of the `github_repository` resource (`Checkout` in C# and Go).